A lab technician returns from a long leave, opens her laptop, and finds that the standalone research app she used every day no longer lets her in. She wonders whether the product has been shut down for good or whether she should look for a replacement from another vendor.

The standalone Claude Science desktop app has closed, but Claude Science itself continues: it is now in Claude. Access to the desktop app ended on December 16, 2026 for Pro, Max, Ultra and Team plans, and on January 8, 2027 for Enterprise plans. The technician should use Claude Science in Claude from now on. Her saved work from the desktop app won't be deleted, but it won't move automatically, so she needs to add it to Claude at claude.ai/move-claude-science.